A smoke test for a laundromat chain's help assistant should prove that a freshly created assistant really is set to US processing. The Python developer wonders how to set that up and how to read it back without a second request.

In Claude Managed Agents (beta), the Python SDK does both in one call. He passes `model` as an object with `inference_geo` beside `id`, and the response's `model` object carries the pin:

```python
agent = client.beta.agents.create(
    name="Geo-pinned assistant",
    model={"id": "claude-opus-5-6", "inference_geo": "us"},
    system="You are a helpful assistant.",
)
print(f"Inference geo: {agent.model.inference_geo}")
```

His test can compare `agent.model.inference_geo` with `"us"`. Should the chain want a different setting later, he updates the agent's `model` object. Supplying another value changes the pin, and supplying `model` without `inference_geo` clears it.